Patient intake forms at a dental group will soon be summarized by Claude in Microsoft Foundry. Because the forms hold protected health information (PHI), the developer's to-do list has two entries: arrange coverage for health data, and separately ask Anthropic to retain nothing.

One arrangement is enough. For an organization that handles PHI, HIPAA readiness is the one to use, and legacy zero data retention (Legacy ZDR) isn't also needed. HIPAA readiness on Foundry requires a Business Associate Agreement (BAA) with Anthropic, the HIPAA configuration on the Azure subscription, and a BAA with Microsoft for deployments hosted on Azure.

Coverage has limits. Claude Code through Microsoft Foundry isn't covered, so PHI must stay out of those sessions. Before sending any PHI, the developer checks "What HIPAA readiness does not cover" for other exclusions.